**I'm fairly new to Claude Code and I heard the Elisa founder's trick was one big CLAUDE.md at the root of the repo. Is that what the Code with Claude talk recommends?**

Not quite. The claude.com description of the Code with Claude session on coherence at Claude Code speed says the founder of Elisa, a Claude Code hackathon winner, puts a CLAUDE.md file at every directory level. Those files serve, in the description's words, "as a system prompt for the codebase". A second practice accompanies them: the founder keeps a staleness table "so docs never rot", meaning the documentation doesn't fall out of date. Both are presented as ways of keeping Claude Code architecturally coherent at roughly 10,000 lines of code per day.